`instructions` has a side effect on nine models when used with threshold compaction, the Claude Messages API's beta automatic summarization (`compact_20260112`). Given a custom prompt, these models build the summary from the visible conversation only:

- Claude Fable 5.2 and Claude Fable 5.1
- Claude Mythos 5.2 and Claude Mythos 5.1
- Claude Opus 5.6 and Claude Opus 5.5
- Claude Sonnet 5.6 and Claude Sonnet 5.5
- Claude Haiku 5.5

Anything that exists solely in earlier thinking blocks is therefore missing from the result. Leave `instructions` unset, which keeps the default prompt, when those details are needed.